# Claude Opus 5.6 Across the Claude API, Google Cloud and Amazon Bedrock

Claude Opus 5.6 (`claude-opus-5-6`) targets long-running agentic coding and knowledge work. Its thinking, effort and tool choice settings are the ones Claude Opus 5.5 accepts, so those parts of a request carry over. Several other changes show up differently depending on where the model is called. Cloud platform users should first confirm their platform's model ID and setup.

**Data retention.** Claude Opus 5.5 places no retention requirement on callers. Claude Opus 5.6 needs 30-day data retention, with an exception for organizations eligible to use it under zero data retention (ZDR). The Claude API answers a noncompliant request with a 400 error. Claude Models on Google Cloud (Google managed) answers with a 403 error until data sharing is turned on. Anyone on Legacy ZDR or on a cloud platform should find out before switching whether retention has to be enabled.

**Schema mismatches.** Structured outputs and strict tool use hold the model's output to a schema. In rare cases a Claude Opus 5.6 response doesn't match, and it can carry the stop reason `schema_enforcement_failed`, a value Claude Opus 5.5 never returns. Amazon Bedrock reports the mismatch as an error instead. An application that runs on more than one platform needs both paths: a stop reason check ahead of parsing JSON or running a strict tool call, and error handling for Bedrock.

**Computer use.** On Amazon Bedrock, Claude Opus 5.5 accepts the `computer_20251124` computer use tool. Claude Opus 5.6 rejects that tool with a 400 error. The replacement is the `computer_toolset_20260801` toolset, and adopting it also means updating the agent loop.